**I pointed a federation rule at the wrong workspace in my Anthropic Terraform config. If I just fix the workspace ID, Terraform will update the existing resource in place, right?**

No. In the Anthropic Terraform provider (`anthropics/anthropic`, in public beta), the `anthropic_federation_rule_workspace` resource has two required String arguments, and neither one can be updated in place. `federation_rule_id` is the ID of the federation rule, and `workspace_id` is the tagged ID of the workspace to enable that rule for. Editing either value replaces the resource, which means Terraform destroys the existing one and re-creates it with the new value. Correcting your `workspace_id` will therefore lead to a destroy followed by a create. The same thing happens if you keep the workspace and change `federation_rule_id` instead.